**Repository too large to bundle for a cloud review**

A branch review in Claude Code packages your repository state and uploads it to a cloud sandbox, and some repositories exceed what can be bundled. Claude Code then suggests a different path. If the repository lives on `github.com`, the steps are to push the branch, create a draft PR, and run `/code-review ultra <PR-number>` with that PR's number. Reviewing by pull request number is called PR mode in ultrareview, which is a research preview feature.